A law librarian is asked by the partners how a legal technology vendor checks whether an AI model can do real lawyer work. For Harvey, the legal AI company, the answer is BigLaw Bench. This is Harvey's proprietary benchmark, a test that measures an AI's ability to complete real-world legal tasks, and Harvey runs every model through it. Anthropic's case study on Harvey describes grading along two lines. Substance includes accuracy, materiality and hallucination rates. Form covers qualities such as tone, length and formatting. An output is therefore judged both on what it says and on how it is presented. Niko Grupen, Harvey's Head of Applied AI, said, "Evaluation of models for domain-specific tasks is one of our core strengths at Harvey."